Anyone who wants to learn to build agents, implement tool use, and set up retrieval-augmented generation (RAG) with Claude on Google's cloud can do so at no charge, and finishing earns a certificate. The material follows a deployment from initial setup through to production. This training is the complimentary certification course that Anthropic features for Claude on Google Cloud.